Three things must be in place before non-engineers can start capturing ideas as version-controlled proto-specs: access to Claude for those people via claude.ai or Cowork, a template everyone has agreed on, and a shared, version-controlled location for the files that the product owner keeps an eye on. No earlier play has to be adopted first. These are the getting-started requirements that Anthropic's AI-native SDLC playbook gives for its `intent.md` play in the Plan stage.